**MCP tool `name`: length and character rules**

The `name` of a Model Context Protocol (MCP) tool is its unique identifier, and specification 2026-07-28 gives it several SHOULD-level rules. It SHOULD be between 1 and 128 characters long, inclusive, and SHOULD be considered case-sensitive. The only characters allowed SHOULD be ASCII letters (A-Z, a-z), digits (0-9), underscore (`_`), hyphen (`-`) and dot (`.`). Spaces, commas and other special characters SHOULD NOT appear. `getUser`, `DATA_EXPORT_v2` and `admin.tools.list` are all valid.